**I'm new to admin work on our Claude Team plan. What should be lined up before I try Claude-issued auth on a connector?**

Claude-issued auth is the beta option in Enterprise-managed auth (Team and Enterprise plans) where Claude itself signs members in to a connector. Check four things first:

1. The connector's provider supports Claude-issued auth.
2. Someone with admin rights in the connected service, possibly you, can add a trusted issuer to your workspace there.
3. Each user's Claude email matches the email on their account in the connected service, since email is how users are matched.
4. You meet any requirements the provider adds, such as SSO on their side. The provider's setup guide lists these.